**So this is odd. My Java code lists a Managed Agents session's files the moment it goes idle, and the agent's output isn't there. Did it get lost?**

A missing entry at that instant may just be timing. In Claude Managed Agents, output files can take a few seconds to be listed after the session goes idle, so a listing made right at idle may not include them yet. Wait a few seconds and repeat the session-scoped beta call in the Anthropic Java SDK:

```java
var page = client.beta().files().list(FileListParams.builder()
    .scopeId(session.id())
    .addBeta("managed-agents-2026-04-01")
    .build());
```

Iterate the fresh result with `page.autoPager()`. That list also holds files you mounted, so seeing some entries does not show that the outputs have arrived.